The effort level is a setting found in Claude's model menu. When a user runs a financial analysis with Claude Opus 5.5 and the plan involves complex, interdependent variables, they can raise the effort level there. Doing so is an optional step, unlike uploading the financial documents, which is required context for the analysis.